Smarter, faster decisions made with accurate, up-to-date business information are the goal that one Claude marketplace listing sets for its plugin. To get there, the listing says, raw data from platforms like Google Ads, Facebook, HubSpot and Salesforce is fetched and turned into actionable intelligence. The plugin described in those terms is the Coupler.io plugin for Claude.